For an in-house practice with one client, having matter workspaces switched off is normal, so Anthropic's ip-legal plugin (claude-for-legal repository) does not treat it as an error. Claude is instructed to explain the disabled state, leave the skill unrun, and suggest that anyone who really works across multiple clients re-run `/ip-legal:cold-start-interview --redo` and choose a private-practice setting. This instruction comes from the matter-workspace skill and applies when `Enabled` is `✗` under `## Matter workspaces` in the practice-level CLAUDE.md.